`session.rtms_started` and `session.rtms_stopped` are the webhook events that Zoom Realtime Media Streams (RTMS) uses for Zoom Video SDK sessions. The payload identifies the session by `session_id`. The app type is a Video SDK App, whereas meetings and webinars use a General App, according to the `zoom-rtms` skill in the partner-built Zoom plugin for Claude.